**If an admin deletes a Smart Reports template, do we lose all the reports built from it? And does the Claude Compliance API track template changes at all?**

The reports survive. Deleting a Smart Reports template is permanent for the template, but reports already started from it are kept.

A template is something that reports can be started from, and organization admins manage them. `GET /v1/compliance/activities` logs three template activities:

- `claude_insights_report_template_created`: an admin saved a new template.
- `claude_insights_report_template_updated`: an admin saved changes to one of the organization's templates.
- `claude_insights_report_template_deleted`: an admin permanently deleted one.

Any of these names can go in the `activity_types[]` filter.